**An imported conversation with no connection to its host**

A conversation from a remote Code session may show up after an import as a session on the new device, with no connection to the SSH host or to Windows Subsystem for Linux (WSL) where the original ran. It is only a copy that the zip file held. The SSH or WSL session itself wasn't moved, because a Claude Desktop on third-party (3P) export excludes Code sessions of both kinds.